A platform engineer runs coding agents for several teams inside isolated cloud environments, and the teams do not agree on one agent. Some use Claude, some use Codex, and others use Gemini. She wants every session to pass through the same sign-in gate no matter which agent a team picks. The Ory Agent Plugin for Claude Code includes `ory-e2b-sandbox` for this. The skill scaffolds a sandbox template for E2B (e2b.dev) that boots with `@ory/claude-code` preinstalled. According to the plugin's marketplace listing, the result is that every Claude, Codex, Gemini, OpenClaw or OpenCode session running inside the sandbox is gated by Ory auth. Because the package is part of the template at boot, the gate applies to sessions inside that sandbox across all five named agents.